A weather tool can answer with readable text and also hand back the same information as JSON with named fields. The example Rust weather server for the Model Context Protocol (MCP), built on the `rmcp` crate, does both in every tool, and the JSON half is called structured content. Its shape comes from Rust types that the developer writes: `Alert` for the elements that `get_alerts` returns, and `Forecast` with its nested `Period` values for `get_forecast`.

```rust
#[derive(Debug, Serialize, JsonSchema)]
pub struct Alert {
    event: String,
    area: String,
    severity: String,
    description: String,
    instructions: String,
}
```